A refresh token that worked yesterday can be rejected today although nothing changed in the app's code. One explanation, for apps using the Sign in with Claude beta, is the user's own choice: they may have removed the app from their Claude account on claude.ai. That action is an unlink, and it stops the refresh token immediately. The app's refresh then fails with `invalid_grant`. Since Anthropic gives no notification of the unlink, the app handles the error by treating the user as signed out and sending them through sign-in again with offline access, the approval for keeping access.